The email-sequence skill in Anthropic's Marketing plugin has separate templates for re-engagement and win-back. Re-engagement is 3-4 emails over 10-14 days: "We miss you" with a compelling reason to return, a value reminder of what recipients are missing, an incentive or exclusive offer, and a last chance with a clear deadline. Win-back is 3-5 emails over 30 days: a friendly check-in asking what went wrong, what is new since they left, a special offer or incentive to return, a feedback request even if they do not come back, and a final goodbye with the door open.